**Q: My Claude API key is a service account key scoped to our whole organization. Where does the workspace go when I call the API from Python?**

It goes in a request header. When the key you use with the Anthropic Python SDK is a personal key or a service account key scoped to the organization, set the workspace ID in the header named `anthropic-workspace-id`. Your key fits that condition, so send the ID of the workspace you want as that header's value. The SDK has a per-request option for this, described under "Select a workspace" on the Developer API keys page.